While building a crossword-clue generator, a hobbyist plans the `except` block as the first line of defense: when it fires, the Claude API call has failed once, so the code should immediately try again. That picture of the timing is wrong.

The Claude API SDKs have their own retries, and an error reaches application code only after those retries, if any apply, have failed. When a Python branch such as `except anthropic.RateLimitError` runs, the SDK has already used whatever retries it was going to make for that request. The handler is therefore a good place to log `e.request_id`, tell the user, or set the puzzle aside, and any extra retry there comes on top of the SDK's attempts.

Streams have a separate rule. An error that arrives as an event after a stream has started isn't retried by the SDK.